Drift and regressions can appear in a live Skill as workflows and models evolve, which is why evaluations are rerun periodically. User feedback and usage patterns add to the picture. For usage, the application has to log which Skills each request includes, because the Skills API currently provides no usage analytics. In the enterprise lifecycle of Agent Skills for Claude, these activities make up the monitor step.